To leave Claude with inherited instructions alone in one Slack channel, remove the ones the channel added itself. In Python, the removal is an update to the channel's `slch_` ID:

```python
client = anthropic.Anthropic()

channel = client.beta.organization.claude_tag.slack_channels.update(
    "slch_011CZkZmRt4vNq8sHbYw2KdX",
    settings={"instructions": None},
)
```

No instructions appear on the returned object afterward. The `None` value clears the `instructions` setting in the Claude Tag API, which is a beta and is limited to Claude Enterprise organizations.